**Showing people `rbac_group_...` strings in our admin dashboard is pretty unfriendly. Does the Claude API give me anything human-readable for a group?**

Yes, two fields in the Get Compliance Group response (`GET /v1/compliance/groups/{group_id}`) serve that purpose. The `name` field is a string with the group's name, and the `description` field is a string with the group's description. For the group with ID `rbac_group_012rppKaSVsmTo6NqRDXQXNF` in Anthropic's example response, they read:

```json
"name": "Engineering Team",
"description": "All members of the engineering organization"
```

Your dashboard could use `name` as the label and show `description` beneath it. Both are typed as plain strings, unlike `roles`, `created_at` and `updated_at`, which may be null.